**Setting or clearing an Asana custom field**

Choosing an enum value for a custom field on an Asana task requires the option's `gid`, the string that identifies it; `GET /custom_fields/{custom_field_gid}` returns the field with its `enum_options`. Other values are given as a string or a number, and sending `null` empties the field. In each case, the asana-api skill in Anthropic's claude-tag-plugins repository has the caller write `{"{field_gid}": value}` into `data.custom_fields` and send it with `PUT /tasks/{gid}`.